The balance sheet structure in the 3-statement-model skill's formula reference (anthropics/financial-services, model-builder plugin) divides assets into current and non-current groups and names where each figure comes from. Cash is the cash flow statement's ending cash, while Accounts Receivable and Inventory come from the working capital (WC) schedule. Net property, plant and equipment comes from the depreciation and amortization (DA) schedule, and the deferred tax asset for net operating losses from the NOL schedule.

```
ASSETS
  Cash (from CF ending cash)
  Accounts Receivable (from WC)
  Inventory (from WC)
  Total Current Assets
  
  PP&E, Net (from DA)
  Deferred Tax Asset - NOL (from NOL schedule)
  Total Non-Current Assets
  Total Assets
```